**A colleague says that after a tunnel ID mix-up we can reuse our credentials as long as the connect token shows up on the right MCP tunnel in Claude Enterprise. True?**

That's one condition out of three. To skip getting credentials for the correct tunnel, all of these must be true:

- The install's connect token appears on the correct tunnel's page in claude.ai.
- The fingerprint of the install's certificate authority (CA) appears on that page and is not revoked.
- Setup has never passed using a setup token from another tunnel.

If all three hold, go on to deploying the corrected value. If any fails, work through the credentials stage. A token already listed there still lets you omit storing a new connect token, but the CA steps remain. Separately, an install where only the domain was wrong skips credentials altogether.